A freelance web developer named Tomasz can't work out why one client project always starts its phone-accessible coding server in a particular mode. He has no memory of configuring it.

Claude Code Remote Control, which connects claude.ai/code and the Claude mobile apps to sessions on his machine, saves a spawn mode per project from a choice he made in his own terminal. There are two possible origins. If `claude remote-control` asked `Spawn mode for this project:`, Claude Code kept his answer: `1` for `same-dir` or `2` for `worktree`. If he pressed `w` while the server ran, Claude Code kept the mode he switched to, even on a run started with `--spawn same-dir` or `--spawn worktree`. A startup `Spawn mode` line with `saved for this folder` confirms that a saved mode is in use. Remote Control needs a Pro, Max, Ultra, Team, or Enterprise plan.